The `between_tools` thinking type is the lowest thinking setting on Claude Sonnet 5.5, and it turns off up-front thinking. Adaptive thinking, in which the model decides how much to think, is on by default for this model. To switch off the up-front part, send this setting with the effort parameter at `high` or below:

```
thinking: {type: "between_tools"}
```

The `"disabled"` type is not an alternative, because Claude Sonnet 5.5 answers it with a 400 error.